**The / menu for MCP prompts in Claude Code**

An MCP prompt is a saved message offered by an MCP server, and in Claude Code a person sends it from the list of commands. The person types /, picks the prompt, and Claude Code adds the saved message to the conversation. Prompts don't have to be entirely fixed text: one can include blanks for short values, such as a date. A team's recurring request to book a meeting room is a typical example of a message kept as a prompt.